**Q: I've got older Python code that calls `client.beta.files`. My understanding is that it broke once the Files API went GA and I have to rewrite all of it. Is that so?**

No, the old calls keep running. The Claude Skills Cookbook states that the Files API is GA (generally available) in the Anthropic SDK 2.x, and for that reason its calls live on `client.files`. It adds that the older `client.beta.files` namespace still works.

The cookbook's README examples use the GA namespace, so a download of a file that a skill generated looks like this:

```python
content = client.files.download(file_id="file_abc123...")
```

With SDK 2.x, `client.files` is where the cookbook shows downloading, metadata retrieval, listing and deletion.